**Registering an OpenTelemetry destination for an organization**

An organization registers an OpenTelemetry destination in the beta Claude API through the endpoint named Create a Telemetry Destination:

```
POST /v1/organizations/telemetry_destinations
```

To review the registered destinations, or to find just those covering particular workspaces, it sends `GET` to the same path. That operation, List Telemetry Destinations, orders results with the newest destination at the top, and its restriction by workspace is optional.